To estimate the cost of working with an uploaded contract on Claude Platform, look at the messages that use it and ignore the file management calls. File content that goes into a Messages API request is billed as input tokens. Uploading the contract, listing stored files and deleting the contract afterward cost nothing. That split between free file operations and billed content is how pricing works for the Claude Files API.